**Switching Claude Code's style from a phone, the web, or an Agent SDK session**

Changing how Claude responds does not depend on an interactive terminal session. With Claude Code v2.1.269 or later, the change can be made in an Agent SDK session, in non-interactive mode, or through Remote Control from the mobile app or web, where the choice is limited to built-in styles for both listing and selecting. The tool in all of these places is the `/output-style` command, which sets the output style: the session-wide instructions for Claude's role, tone, and format.